**Prior treatment, biomarker and consent criteria in the clinical-trial-protocol skill**

Inclusion criteria written with the clinical-trial-protocol skill (Anthropic's anthropics/healthcare repository) contain 1-2 prior-treatment criteria, which require participants to be treatment-naive or to have had specific treatments, with washout periods if prior treatments are allowed. They contain 0-2 tissue or biomarker criteria, covering archival versus fresh biopsy and processing requirements, or a biomarker status such as PD-L1 expression or HER2 status. Two consent and compliance criteria complete the group: ability to understand and give written informed consent, and willingness and ability to comply with study procedures and follow-up.